**Claude's code calls my tool through programmatic tool calling, and the job can take ten minutes. A running result isn't accepted. What should I send back?**

The code that Claude wrote waits about 4 minutes for the tool result, and its calls can't be async, so each one gets a single final result on the Messages API.

Work that finishes inside that window is simple: send the final result when it's done. A ten-minute job won't fit, so send one final result within the roughly 4 minutes and state in it that the work is continuing. Claude can then collect the output through a later tool call, for example to a tool that reports the job's status.